**Q: I'm curious how Anthropic frames its work with Binti. Is it treated as an ordinary commercial customer, and which product does Binti use?**

Binti, a technology company that serves child welfare agencies, built its integration on the Claude Platform. The purpose was to help social workers make more informed decisions and spend less time on administrative work, so they can focus on connecting with families. Anthropic's case study lists Binti's industry as "Beneficial Deployments" and describes the work as an important partnership in social services that forms part of the broader "AI for Good" initiative.